Marta runs IT for an architecture firm that uses Claude Desktop on 3P, the third-party mode of Claude Desktop that an organization sets up through managed configuration. Her network team asked where the app fetches the previews shown when Claude produces an artifact or a file, and whether they could come from a server at `https://previews.example.com` instead.

The key for this is `userContentRendererUrl`, shown in the app as "Artifact preview iframe origin" and available since version 1.24012.0. It takes a string: the HTTPS origin of the server that artifact and file previews load from. Left unset, previews load from www.claudeusercontent.com, which answers the first question. To change it, Marta sets the value to `https://previews.example.com` in an MDM profile, the local configuration file, a bootstrap server's response or the Admin Console.